**Truncated replies counted as successes in a Ruby batch**

*We track a success rate for our Claude API Message Batches by counting `:succeeded` entries in Ruby. It shows 100%, yet a few stored answers stop mid-sentence and one is a refusal. I expected those to be `:errored`.*

They belong under `:succeeded`. In the Claude Ruby SDK, that result type includes replies that were refused and replies that were cut off, so it doesn't prove the answer is complete. The field to inspect is `result.message.stop_reason`, which gives the reason the reply ended:

```ruby
result = entry.result
if result.type == :succeeded
  puts "[#{entry.custom_id}] #{result.message.stop_reason}"
end
```

Check that value before treating a reply as finished, and base your metric on it in addition to `result.type`.